**Q: Do I have to write a custom tool for every Asana or GitHub action my Claude Managed Agents agent should take, or is there a standard way in?**

The standard way is MCP (Model Context Protocol). MCP servers expose standardized third-party capabilities for services such as Asana, GitHub and Linear, and Anthropic's orchestration layer runs those tools, whereas your own application has to run custom tools.

Two pieces go into the agent at creation. Declare the server in `mcp_servers`, and grant access to its tools with an `mcp_toolset` entry in `tools`. With Linear as the example:

```json
{
  "mcp_servers": [
    { "type": "url", "name": "linear", "url": "https://mcp.linear.app/mcp" }
  ],
  "tools": [
    { "type": "mcp_toolset", "mcp_server_name": "linear" }
  ]
}
```

Access is granted per server. The OAuth credentials are stored separately in a vault, attached with `vault_ids` at session creation.